A Bedrock project is the level at which an Enterprise Frontier Safeguards (EFS) platform on Amazon Bedrock switches EFS on. EFS keeps retained prompts and responses in storage that the customer controls, and a platform is a company that serves Claude through Bedrock to its own customers, called end customers. Every end customer who uses EFS receives a dedicated project in the platform's AWS account. That project is linked to the customer's own user profile in the platform's Anthropic organization. At the level of the AWS account itself, EFS stays off.